**Where the beta name goes on bedrock-runtime**

A developer is porting a sales-coaching chatbot to Amazon Bedrock (bedrock-runtime). The bot condenses earlier role-play rounds while the trainee keeps talking, and he isn't sure how to switch that capability on in the new environment.

The capability is background compaction, in which a summary is written alongside the live conversation and swapped in afterward. It's in beta and depends on the value `compact-2026-09-04`. Although that value is called a beta header, bedrock-runtime takes it differently. The feature is offered through the InvokeModel API, and the beta belongs in the request body.

His port therefore has two requirements: call InvokeModel, and include `compact-2026-09-04` in the body he sends. He also needs a model that bedrock-runtime supports for this feature, such as Claude Opus 5.6, Claude Sonnet 5.6 or Claude Haiku 5.5.